A hobbyist wants her email agent to track seed orders for a community garden. She has written a TypeScript type for the orders, dropped it next to the React client code, and now wonders where it belongs and where to look for records when something goes wrong.

The UI State and Components Specification in the email-agent demo of anthropics/claude-agent-sdk-demos sets out the layout. UI state templates, the TypeScript files that define each kind of persistent data, go in `agent/custom_scripts/ui-states/`. Examples there include `financial-dashboard.ts`, `package-tracker.ts` and `task-board.ts`, and a custom state gets its own `.ts` file beside them. UI state logs are kept by date in `agent/custom_scripts/.logs/ui-states/{date}.jsonl`.

Her new template would be saved as, say, `agent/custom_scripts/ui-states/seed-orders.ts`, and the dated `.jsonl` files hold the logs.